Four conditions decide whether claude.ai shows the control for linking a Claude Enterprise organization with a Claude Console organization. The organization needs a parent organization and a verified domain, it must not be a hybrid deployment, and its parent must not be enrolled in Centralized Management. If any of these fails, the primary owner will not see **Merge organizations** on the Organization and access page under **Organization settings**.